The finance controller at a startup opens the monthly invoices and finds that one paid data service cost far more than usual. The logs show the company's AI agent making the same expensive request over and over. She asks whether someone could cause that on purpose. Anthropic's guide "Zero Trust for AI Agents" says such attacks exist and calls them resource exhaustion attacks. They exploit the automated nature of agent operations. The mechanism that the guide names is loop amplification, which causes agents to repeatedly call costly APIs. It gives two results: denial-of-service conditions, where a service becomes unavailable, or billing spikes like the one on her invoice. The guide lists these attacks under tool and resource misuse.